Once an app is registered in the Claude Console, its code needs a way to point at that registration. The link is an identifier beginning with `clid_`, shown on the **Overview** tab of the app integration. The Xcode project needs a change too: under **Signing & Capabilities**, the app target must have the **App Attest** capability. In the Claude for Foundation Models Swift package (beta), the identifier goes into `.appAttest(clientID:)`:

```swift
let model = ClaudeLanguageModel(name: .sonnet5, auth: .appAttest(clientID: "clid_..."))
```